**Which MCP Inspector requests are screened for cloud metadata addresses**

When the web client of MCP Inspector v2 fetches a Server Card or an AI Catalog, the request travels through the backend and is screened against link-local and cloud metadata addresses, just as OAuth requests are. Two kinds of traffic go unscreened. The connection to the MCP endpoint you configured yourself is never checked. The **CORS (this browser)** probe among the hosting checks leaves directly from the page, because its purpose is to exercise the browser's real cross-origin policy. The screening mechanism is called the destination guard.